**Why one connected app may not accept files from Claude**

An architect has two apps connected to Claude. Claude sent a project summary to the first one when she asked, and she wants to know whether the second will behave the same way.

The answer depends on the second app's connector. Claude's connector file transfers, which let a user send files to a connected app and save files the app offers, work with directory connectors whose developers have added file support. Two conditions are contained in that rule: the connector is a directory connector, and its developer has added file support.

Having an app connected is therefore not enough to tell her that file transfers will work with it. For the second app, the architect's question is whether the developer of its directory connector has added file support.